A game developer is asked to rebuild something much like a word game she wrote long ago and dreads starting over from an empty file. An engineer at Super Teacher, an AI tutoring platform for elementary schools, faced nearly the same task: he needed a spelling game similar to one he had built years earlier. Founder Tim Novikoff recounted in Anthropic's case study, "Instead of spending weeks coding from scratch, the engineer described what he needed to Claude. Within hours, the game was 80% complete." The game was not finished at that point, and Super Teacher's code undergoes human engineer review before deployment. Novikoff said such acceleration lets the team focus on enhancing the educational experience rather than basic implementation.